# The `/analyze-fx-carry` Command in the LSEG Financial Analytics Plugin

The LSEG Financial Analytics Plugin is a partner-built plugin in the GitHub repository anthropics/financial-services. It packages LSEG's financial analytics MCP tools into eight workflows. One of them, `/analyze-fx-carry`, is defined in `plugins/partner-built/lseg/commands/analyze-fx-carry.md` and evaluates foreign exchange (FX) carry trade opportunities for a currency pair. It does so by combining five kinds of information: spot rates, forward points, the carry term structure, volatility risk and historical price context. The data comes from LSEG tools for FX pricing, forward curves, volatility surfaces and historical data.

## Inputs

Only the currency pair is required; USDJPY, EURUSD and AUDUSD are the examples given. Two inputs are optional. The target tenor, meaning the forward horizon being priced, defaults to 3M, and the valuation date defaults to today. The argument hint reads:

```
<currency pair e.g. USDJPY> [tenor e.g. 3M]
```

## Workflow

Seven steps make up the command:

1. Gather input.
2. Get the spot rate.
3. Price the forward at the target tenor.
4. Map the full carry curve.
5. Assess volatility risk.
6. Get historical spot context.
7. Synthesize the report.

Steps two through six each call one tool, so five tools run in sequence: `fx_spot_price`, `fx_forward_price`, `fx_forward_curve`, `fx_vol_surface` and `tscc_historical_pricing_summaries`.

## Companion files

The command file sets out the procedure and refers elsewhere for background. Domain knowledge on carry frameworks and risk metrics is in the fx-carry-trade skill, while CONNECTORS.md lists the tools that are available.